The Ralph Loop plugin for Claude Code has a documented Windows issue in its Stop hook, the bash script that blocks Claude from exiting and re-sends the prompt. According to the plugin's README, the `bash` command on Windows may resolve to WSL bash instead of Git Bash. WSL bash is often misconfigured, and the hook can fail when it is the one selected.